**Two ways to connect a Claude ticket router to a support system**

A script that uses the Claude API to classify a support ticket's intent handles only one part of ticket routing. Something has to hand it tickets, so proper integration starts with a decision about where the script sits in the architecture of the overall routing system. Two designs are available, called push-based and pull-based, and they differ in which side starts the work.

In the push-based design, the support ticket system makes the first move. A system such as Zendesk sends a webhook event to your routing service, and that event triggers your code. A webhook is a request that one system sends to another when something happens. The routing service then classifies the ticket's intent and routes it.

The pull-based design reverses the direction. Your code runs on a schedule that you set, fetches the latest tickets from the support ticket system, and routes them at pull time. Tickets are therefore handled when the next pull happens, and no incoming event starts the process.

One requirement applies to both designs: the classification script has to be wrapped in a service. Choosing pull over push, or push over pull, does not remove that step. With push, the service is what the webhook event reaches. With pull, the service's code is what retrieves tickets on the schedule and routes them.